Applying the HIPAA configuration to a Claude Enterprise organization puts no cap on how long Claude Code session data stays on a computer, and developers are free to extend the retention period in their personal settings. To make all computers delete old session data after an identical number of days, an administrator sets `cleanupPeriodDays` in managed settings. The right value is whatever number of days the organization's records policy permits a computer to keep session data. A managed value wins, because Claude Code then disregards what the developer chose.